**Our chat app runs a Claude Agent SDK agent that searches and reads lots of files before answering, and users think it froze. What should we build?**

Build a streaming UI that combines text and tool streaming. This Agent SDK pattern is useful for chat interfaces that need to show progress during multi-step agent tasks, such as finding all the TODO comments in a codebase. Enable partial messages (`include_partial_messages=True` in Python, `includePartialMessages: true` in TypeScript) so that you receive events as they're generated. Text streams to the screen normally when the agent isn't in a tool. When a tool call starts, the interface shows a status indicator like `[Using Read...]`, and tool completion triggers a "done" message. A flag such as `in_tool` tracks which state you're in.